Amara, a site reliability engineer, pastes an enormous server log into a fresh Claude Code session and asks one question about it. The context is now full, so she tries to shrink it by running `/compact`, the command that summarizes a conversation to reduce context size. Claude Code answers:

```
Not enough messages to compact.
```

She assumes a bug, since the context is clearly packed. The message has a specific meaning, though: the conversation has too few turns to summarize. A full context and a long conversation are different things. When a single large paste is what filled the context, there may still be only a turn or two, and Claude Code can return this message even with the context full. Amara's session, with one giant log and one question, fits that case.